**Q: My alert fires on `exception` events. Will that catch every failed `agent.subagent_stream` request from Claude for M365?**

No, it catches only some. These spans record model requests from a slide's or document's visual check, a PowerPoint slide worker, or the check behind Word's `explain_edits` tool. The `exception` event is added only when a slide's visual check or a slide worker's request fails.

A failed request of another kind, such as the `explain_edits` check, shows only as the `error.name` attribute (the exception class name) and an error status. Alert on `error.name` or the span's error status to include those failures.

This applies to a custom OpenTelemetry collector, available to Claude Enterprise organizations and direct-provider deployments (Amazon Bedrock, Vertex AI, Microsoft Foundry, or an LLM gateway).